**If my plugin works in Claude Code, can I count on it behaving the same in chat and Cowork?**

No, you shouldn't assume so. People add a Claude plugin once and use it across claude.ai, the desktop and mobile apps, Cowork, and Claude Code, but chat, Cowork, and Claude Code each load different parts of the package. Look at plugin feature support across platforms early, while you're laying out the folder and manifest and before you commit to a design, so the design doesn't rest on a piece that your users' surface won't load. Later, before publishing, test the plugin on each surface: claude.ai, Cowork, and Claude Code.